Levels 1 to 6, covering the stretch from a student's first piano lessons to about four years of playing, set the difficulty of the new sight-reading exercises that Claude's Sight Reading plugin can write. Once a level is chosen, the result is a printable PDF together with a page for hearing the exercises played aloud. The skill responsible for this work is piano-exercises.